A request to diagnose a device with no serial number is refused in code in the v1 variant of the support-desk example in anthropics/single-agent-loop-kit. That rule came with an edit to `app/orchestrator.py`, which also took `diagnostics` out of the `delegate` enum. In its place the router gained a new tool whose `serial` and `question` parameters are both required, and the tool is named `diagnose_device`.